A wedding photographer keeps her business notes in Notion and wants each monthly financial review filed there without replacing last month's.

The month-end-prep skill in Anthropic's Small Business plugin follows the owner's stored output preference. When that preference is docx, md, notion or canva, Claude is told to deliver the same close content in that form:

- A docx or md preference produces a DOCX or markdown file.
- A notion preference produces a page created via the connector, in a named destination, never overwriting.
- A canva preference produces a Canva Doc via the Canva connector, as a new design each run, named with the date, with tables turned into lists.

If Notion or Canva is not connected, Claude falls back to the visual artifact (an HTML page) and says that is why. The close packet's xlsx and PDF keep their formats under any preference.